**A colleague told me the `ant` CLI only authenticates through a browser popup, which would rule it out for my headless server. True?**

Your colleague described only one route. `ant auth login` does open a browser-based OAuth flow against the Claude Console, but the `ant` CLI for the Claude API also supports signing in on a host without a browser.

Other ways to authenticate exist alongside it. The options include:

- Workload Identity Federation
- An API key
- Google Cloud credentials, for Claude Models on Google Cloud (Anthropic managed)

A missing browser therefore doesn't rule out `ant` on your server. The Google Cloud credentials are the option tied to Claude Models on Google Cloud (Anthropic managed).